TAMKO Building Products had been watching extrusion pressure on the polyester mat line at its Columbus, Kansas, plant, where a broken filament forces a stop and restart. CEO David Humphreys told Anthropic that AI revealed this pressure was really an analog for polyester characteristics and other key factors. He said Claude went further in the year of the interview, finding that a pump TAMKO already owned could serve as a real-time gauge of polyester viscosity. That gauge gives the plant about an hour of warning before a break.